**The division of labor between agents, deployers and lawyers**

"A lawyer reviews, verifies, decides," and the agents are confined to monitoring, extracting and drafting. Before the output can be trusted, the deploying team has to run its own evaluation, tune the prompts, configure notification routing, choose a cadence and connect MCP connectors to its systems. What it starts with is a working manifest structure, steering-event examples (sample messages for directing an agent), a security-tiered reference architecture and skills from the Claude Code plugins, short of a production-ready agent. These are the terms Anthropic sets for the managed-agent cookbooks in anthropics/claude-for-legal.